Idle can mean "your move" rather than "done" in Claude Managed Agents. A session reports idle while it waits for the client to act, and a Go loop that exits at that moment stops reading a turn that is still open. The Anthropic Go SDK (beta) marks the case on `BetaManagedAgentsSessionStatusIdleEvent`, where `StopReason.Type` is `"requires_action"`. On that value, the loop carries on with the next event.

```go
events:
for stream.Next() {
    switch event := stream.Current().AsAny().(type) {
    case anthropic.BetaManagedAgentsSessionStatusIdleEvent:
        if event.StopReason.Type == "requires_action" {
            continue
        }
        break events
    case anthropic.BetaManagedAgentsSessionStatusTerminatedEvent:
        break events
    }
}
```